Extra Fable usage is available for a limited period following the release of Claude Fable 5.2. It is not permanent, and it goes only to subscribers whose paid Claude plan is eligible. Outside this temporary arrangement, a Pro plan or a standard Team seat does not include Fable 5.2 or Fable 5.1 in its usage limits. Anthropic provides the additional usage through the Claude Fable 5.2 launch offers.